**How many questions per section in doc-coauthoring? And do I need to write full answers?**

Expect 5-10 questions, and full answers are not needed. Clarifying Questions is the first step that each section goes through in Stage 2, Refinement & Structure, of the doc-coauthoring skill in Anthropic's anthropics/skills repository. The skill tells Claude to announce which section it is starting and then ask 5-10 specific questions about what that section should include. Those questions are to be based on the context gathered so far and on the purpose of the section. Claude is also told to let you know that you can answer in shorthand or just indicate what's important to cover.